Full transcripts that mark who spoke and when, AI summaries, action items, soundbites and meeting analytics can all be brought into a conversation with Claude, even for a meeting that has not finished yet. The meetings may have taken place on Zoom, Google Meet, Microsoft Teams or other platforms. The Claude marketplace connector that provides this material from a user's account is Fireflies.